While Claude Code refactored his checkout page, a freelance web developer kept a scratch file of follow-up requests and pasted them in one at a time after each turn ended. When Claude headed in a direction he didn't want, he waited until it finished before correcting it.

Two Claude Code releases removed the need for that scratch file. Version 0.2.75 (April 21, 2025) let users type another message and press Enter to queue it while Claude was still working, so his follow-ups could be lined up without waiting.

Version 0.2.108 (May 13, 2025) went further: messages sent to Claude while it worked could steer it in real time. A correction such as "keep the old function names" could now be typed in the middle of the task.